`/commercial-legal:customize` treats some edits as shared-profile changes: company name, industry, jurisdictions, practice setting and stage. This skill, from the commercial-legal plugin in Anthropic's claude-for-legal repository, tells Claude to write such changes to the shared company profile file:

```
~/.claude/plugins/config/claude-for-legal/company-profile.md
```

Claude is also to tell the user how far the edit reaches, with the note: "This change affects all 12 plugins — any plugin that reads your jurisdiction footprint now sees [new value]."